**`skills-ref validate`**

`skills-ref validate` checks a custom Claude skill's frontmatter against the Agent Skills specification. It is part of the `skills-ref` reference tool, which you install yourself. Run it from the folder that contains the skill directory:

```bash
skills-ref validate ./my-skill
```

When the skill passes, the output is `Valid skill: ./my-skill`. When it doesn't, the command lists each problem it found. Examples include a `name` that doesn't match the directory and a frontmatter field that the specification doesn't define.